Employees creating designs without specialized tools, engineers gaining productivity from code generation, staff quickly writing copy in the right tone for a consistent brand voice, and business teams building custom solutions on their own: these are four outcomes Anthropic reports for one customer. The first of them is described as democratizing prototyping. The customer is Canva, the design and collaboration platform, and the tool behind all four is Claude.